After a teammate polished the wording of a prompt, Mei noticed that the next call from her summarization service to Claude on Amazon Bedrock got no reuse of earlier work. The edit was a single word: "Summarize this" had become "Please summarize this."

That one word explains it. With prompt caching, Claude stores its work on everything before a cache point, the part written `{"cachePoint": {"type": "default"}}`. The cache is used only when the content before that point is completely identical to the earlier request. Even a small change, such as adding "Please" to the beginning, prevents cache usage, and Claude has to process everything from scratch.

Mei's fix is to keep the text ahead of the cache point fixed from one request to the next. Wording that needs to vary belongs after the cache point, where content is not stored and is processed each time.